**One question to ask before leaving a field unset**

During handover of a cooking-class booking bot on Claude Platform, the outgoing developer notes, "Second storage field left alone, not needed." The incoming one wants to know what the team gives up.

The field is **Safety Case and Transcript storage**, part of Enterprise Frontier Safeguards (EFS, in beta). It sets where Anthropic sends Transcripts (readable prompts and responses) and Safety Cases (records with status, policy categories, and any enforcement action). On Claude Platform it's optional. When it reads **Not copied to your storage**, Anthropic isn't copying either kind to the customer's storage. The question to settle is whether the organization has access to the Safety Cases API, because without a bucket under this setting, that access is the only way the team gets Safety Cases.